**Worked example: a hosted marketplace for Claude Desktop on 3P**

An IT team wants to distribute plugins from a web server instead of a Git repository. In the managed-configuration key `allowedPluginMarketplaces`, that calls for an entry with `source` set to `url`.

**Publishing.** The team serves `https://plugins.example.com/marketplace.json`. For a `url` source, this manifest lists each plugin as an `archive`, meaning a zip `url` plus its `sha256`. The zips go on `plugins.example.com` too, since archives must share the manifest's origin. The team opens that host on the firewall. Any credential is sent only to that host.

**Pinning.** The host is public and the team wants `required` installs. On a public host, `required` and `auto_install` need a pin: `manifestSha256` for a `url` source, or a full commit SHA in `ref` for a repository. Only private repositories with a credential, and four Anthropic-curated marketplaces with no `ref`, go without one. With `manifestSha256` set, any file with a different SHA-256 is refused.

**Name check.** Adding `expectedName` makes the app reject the marketplace if its manifest name differs.

```json
{
  "source": "url",
  "url": "https://plugins.example.com/marketplace.json",
  "manifestSha256": "<SHA-256 of marketplace.json>",
  "expectedName": "team-tools",
  "installationPreference": "required",
  "credentialKind": "anonymous"
}
```

**Credential.** `credentialKind` is `anonymous` here, and leaving it unset likewise sends nothing. The alternatives are `userGit` (the user's Git credential), `credentialHelper` (a helper script's output) and `inferenceCredential` (the gateway or bootstrap credential). The last is limited to `url` sources and would require the manifest to be on the gateway's or bootstrap server's origin, which `plugins.example.com` is not.